**Reading one flagged message from the command line**

To fetch a single message that Anthropic flagged for review, put its ID at the end of the review items path on `api.anthropic.com`, then add a version header and a bearer credential:

```bash
curl https://api.anthropic.com/v1/compliance/review/items/$ITEM_ID \
    -H 'anthropic-version: 2026-10-21' \
    -H "Authorization: Bearer $ANTHROPIC_API_KEY"
```

If the reply is a 404, the message doesn't exist, isn't flagged, or can't be read with your credential; flagged messages outside your credential's organization, or belonging to your end customer's user profile or Workspace, may return 404 too. This request is Get Review Item, part of the Claude API's beta Compliance API.